To see how many tokens each request/response cycle of an agent consumed, a Claude Agent SDK app reads two values from each assistant message: an identifier and a set of token counts. Where they live depends on the language. Python puts them directly on the message, as `AssistantMessage.message_id` and `AssistantMessage.usage`. TypeScript nests them one level down in a `BetaMessage`, so the paths are `message.message.id` and `message.message.usage`. The identifier matters because parallel tool calls repeat it with identical counts. Real output totals come from the result message, not from these per-step counts.